**Briefing for Protocol Writers: ISM, QA and QC**

Three abbreviations in the NIH/FDA Phase 2 and 3 clinical trial protocol template name different kinds of oversight. The template is bundled with the clinical-trial-protocol skill in Anthropic's anthropics/healthcare GitHub repository, a skill whose output is a preliminary protocol and does not constitute official FDA or IRB determination or approval.

*ISM: Independent Safety Monitor.* The template's definition allows this role to be filled by a physician, a nurse or another individual with relevant expertise. The person's primary responsibility is timely, independent safety monitoring. In practice this means reviewing adverse events right after they happen or are reported and following them up through resolution. When the ISM recommends on whether the study can safely continue, that recommendation rests on an evaluation of both individual and cumulative participant data.

*QA: quality assurance.* Here the template cites ICH E6, the Good Clinical Practice (GCP) guidance of the International Conference on Harmonisation. Section 1.46 defines quality assurance as "All those planned and systematic actions that are established to ensure that the trial is performed and the data are generated, documented (recorded), and reported in compliance with ICH GCP and the applicable regulatory requirement(s)."

*QC: quality control.* The next ICH E6 entry, Section 1.47, places quality control inside the quality assurance system. It consists of the operational techniques and activities carried out within that system to verify that the quality requirements for trial-related activities have been fulfilled.

By these definitions, the ISM is a person who watches adverse events and the study's safe continuation, QA is the set of actions established to ensure compliance, and QC is the verification work done within QA.